Within 5 business days, a Lead who has raised a matter beyond their Model Context Protocol (MCP) group should get a first response. Three outcomes are possible from the person assigned: binding guidance, a request for more information, or a recommendation that all Core Maintainers deliberate as a group. The assignee is a Core Maintainer designated by that group, should come from outside the organizations of the parties involved, and reports back once the issue is handled. This is how the project's escalation process treats a Lead's request.